The smb-onboard skill in Anthropic's Small Business plugin includes an interview of five questions: what kind of business the owner runs, how many employees it has, the top headaches, the tools in use, and how often the owner wants check-ins. The skill tells Claude to ask one question, receive the full answer, and then ask the next. Its reasoning is that five questions presented together feel like a form, so owners skim-answer or drop off, while conversational pacing produces richer answers and higher completion.